**Why tools from an MCP server need conversion for Claude on Bedrock**

A conversion step belongs between listing tools on an MCP server and sending those tools to Claude through Amazon Bedrock. The cause is a small mismatch: Bedrock requires one format for tool definitions, and the MCP spec defines a slightly different tool schema format. The Claude Academy course "Claude with Amazon Bedrock" flags this schema difference as a gotcha, and its project already includes code that performs the translation.